**PostHog plugin: slash commands for flags, insights, experiments and errors**

The PostHog plugin for Claude Code includes 12 slash commands, which are commands typed with a leading slash. Four of them are:

```
/posthog:flags
/posthog:insights
/posthog:experiments
/posthog:errors
```

`/posthog:flags` handles feature flag management, and `/posthog:insights` handles analytics queries. A/B testing goes through `/posthog:experiments`, while `/posthog:errors` is meant for debugging. The plugin's marketplace listing presents these commands as a way to streamline workflows.